**Questions and answers: the Rodriguez and Abrams session on building on Claude at GitHub scale**

**I build a product on Claude. Was this Code with Claude session meant for me?**
Anthropic framed it that way. The session was presented as offering patterns that developers can apply to their own Claude-powered products, drawn from the experience of GitHub's Copilot team.

**Which techniques did it address?**
Three are named in Anthropic's summary of the talk: caching, evaluation and the new Advisor strategy. The summary gives them as a range, "from caching and evaluation to the new Advisor strategy".

**What problem were those techniques tied to?**
The speakers explained how the Copilot team raises quality and lowers costs while operating at scale. Both aims were part of the same discussion.

**Who gave the talk?**
GitHub CPO Mario Rodriguez presented alongside Anthropic's Brad Abrams, so both the company that builds Copilot and the company that makes Claude were represented.

**How large is GitHub's use of Claude?**
According to Anthropic's Code with Claude session page, the Copilot team delivers Claude to millions of developers. Those developers reach it through Copilot's chat, its CLI (command-line interface), its coding agent and its code review.

**How does Anthropic characterize GitHub as a user?**
The same page states that GitHub's Copilot team "has become one of the most demanding users of the Claude Platform."